To keep product descriptions on brand, a furniture marketplace writes the first few words of Claude's answer itself. Each request ends with a partial assistant reply, "Crafted from", and the model is expected to carry on from there. The developer now wants to try Claude Opus 5.6 (`claude-opus-5-6`) and wonders whether the habit will survive the move.

Supplying the opening of the model's reply is known as prefill. On Claude Opus 5.6, prefill is among the settings that can make a request fail with a 400 error, alongside others such as forced tool use and sampling parameters.

Before pointing live traffic at the new model, the developer should find each place where the marketplace seeds the reply and check it against "Request requirements" in the Claude Opus 5.6 migration guide, at https://platform.claude.com/docs/en/models/opus-5-6/migration-guide#request-requirements.